An agent audits a university website for broken links and outdated course pages. The developer put "don't use too much" in the prompt, but needs the audit to wrap up cleanly and the cost to have a ceiling.

Claude Platform has a budget for each need. A task budget is counted in tokens: it tells Claude how many it has for a full agentic loop, so it can plan the work and finish before running out. A session budget is a hard spending limit in US dollars on one session, measured at public list prices. In Claude Managed Agents, a budget's amount is given in cents, so "500" means $5.

To size inputs such as a huge sitemap, token counting reports how many tokens a message has before it is sent to Claude.